**Can I trust remembered prices and limits for Claude API speed features?**

*I have notes from a while back on fast mode and cache duration. Good enough for planning? And what if I can't get current numbers?*

Check the live documentation first. Before relying on a Claude API latency lever (a change that shortens the wait), confirm its availability, parameters, limits and price there, and look up current pricing before quoting any dollar figure. Claude Code's `/claude-api latency-optimize` workflow fetches those pages, and says so when a fetch fails. If it has a designated stored reference for that lever, it uses it and labels the facts "cached, not verified". Where no figures can be obtained, it states none and sizes the change's effect as largest, medium or small.